Every morning Ingrid pastes a fresh token into her team's plugin catalog, because the server hosting one plugin's archive issues tokens that run out after a few hours.

For a credential that expires, Claude Code supports `headersHelper` on a plugin entry in `marketplace.json`, the file that defines a plugin marketplace. Its value is a command, given as a string, that prints the entry's archive-download headers as one JSON object. Ingrid writes a script that obtains a current token and prints it as a header, then references the script in the entry:

```json
"strict": false,
"headersHelper": "/opt/tools/print-archive-headers"
```

Two conditions apply. The entry must also set `"strict": false`; `strict` decides whether `plugin.json` is the definitive source for the plugin's components, and because it defaults to `true`, she has to write it explicitly. The field also requires Claude Code v2.1.238 or later.